`web_fetch_20250910` is the newest web fetch tool version that a Claude deployment hosted on Azure in Microsoft Foundry accepts, and `web_search_20250305` is the equivalent limit for web search. These are the basic versions of the two tools. Naming a later version in a request to such a deployment produces `400 Bad Request`. Dynamic filtering, response inclusion and cache bypass are therefore out of reach with Azure hosting, and they require a Foundry deployment hosted on Anthropic.